A solutions architect at a Zoom reseller was sketching an internal portal and wanted to know, before committing to a design, which calls deal with customers' paid plans and trials, and whether any of those calls change data.

The Zoom Commerce API reference, `commerce.md`, answers this. It belongs to the rest-api skill of the partner-built Zoom plugin in anthropics/knowledge-work-plugins and groups endpoints by tag. The Subscription tag holds five operations, and every one of them is a GET request:

- `getAllSubscriptions`
- `getSubscriptionDetails`
- `getSubscriptionVersions`
- `getAllTrialSubscriptions`
- `getTrialDetails`

The first three sit under `/commerce/subscriptions` and the last two under `/commerce/trials`. Since the tag lists no POST or PATCH operation, the architect planned these screens as lookups. Scope names are defined per operation, so she checked each operation's page on the Zoom API Hub for the exact scopes before building.